Pick the application type carefully when registering Claude Desktop on third-party (3P) with an identity provider for LLM gateway single sign-on, since the type generally can't be edited later and a wrong choice may mean creating a new application. The registration should be a public/native client rather than a confidential (Web) one. In Entra ID that is the **Mobile and desktop applications** platform, and in Okta it is **Native Application**.